`s3:GetObject`, the Amazon S3 action that reads an object, is absent from the policy of the transcripts role in the Enterprise Frontier Safeguards (EFS) setup for a customer-held bucket on Claude Platform. That role writes, lists and permanently deletes transcripts under `transcripts/` but cannot read one. The review role does hold the action, through `ReviewReadsCasesAndResponses`, but only on two prefixes, so it cannot read a transcript either:

```yaml
Action: s3:GetObject
Resource:
  - Fn::Sub: "${RetentionBucket.Arn}/review-cases/*"
  - Fn::Sub: "${RetentionBucket.Arn}/review-responses/*"
```